**We're on Slack Enterprise Grid and rolling Claude Tag out to more teams. What workspace actions work during read-only mode?**

Read-only mode limits manual changes in claude.ai and Slack and belongs to the Claude Tag API, a beta for Claude Enterprise organizations only. An organization owner can still make a new connection to a workspace or a Grid. A workspace in your Grid is also set up automatically the first time someone uses Claude in it, so a new team can start that way.

Two manual actions are refused, even for an owner: adding a workspace of a connected Grid by hand, and disconnecting a workspace or Grid in claude.ai. Uninstalling Claude's Slack app remains allowed, and it can disconnect a workspace and delete its data.